**Closing an Anthropic Java SDK client with async calls pending**

Closing the client before an async request has finished causes that request to fail. The Anthropic Java SDK adopted this behavior in version 3.12.0, released on 2026-11-20, and it applies to any async call still in flight at the moment the client is closed. Code that inspects the failure will find that the exception is a `RejectedExecutionException`.